**Code review: a stock price tool for the Claude Messages API**

The pull request adds this user-defined tool to the `tools` array:

```json
{
  "name": "get_stock_price",
  "description": "Gets the stock price for a ticker.",
  "input_schema": {
    "type": "object",
    "properties": {
      "ticker": {"type": "string"}
    },
    "required": ["ticker"]
  },
  "input_examples": [{"ticker": "AAPL"}, {"ticker": 123}]
}
```

**Comment 1: the description is too short.** One sentence and an unexplained `ticker` leave Claude with many open questions about behavior and usage. Please state what the tool does, when it should be used, what data comes back, and what `ticker` means. For instance, say that it returns the latest trade price in USD, and describe the parameter as "The stock ticker symbol, e.g. AAPL for Apple Inc."

**Comment 2: the second example breaks the schema.** `input_examples` is the optional array of sample inputs, and every entry has to be valid against `input_schema`. The value `123` is not a string. The Claude API usually answers an invalid example with a 400 error. Please add a test that validates the examples anyway, because the API skips its check in some cases, a schema with a `pattern` being one, and Claude then sees the bad example.

**Comment 3: consider whether examples are needed here.** The field is supported, since it works on user-defined tools as well as on some Anthropic-schema client tools. It is most useful, though, when a tool has nested objects, optional parameters, or format-sensitive inputs, and this tool has one required string. Expect around 100 added input tokens for an example with a few flat values and around 200 for a nested one. Fixing the description comes first.